**Briefing: the verify query in /math-proof:siege and how its report is used**

*Context.* `/math-proof:siege`, a skill in the math-proof Claude Code plugin, ends with a document, proof.md, written by a judge sub-agent. Before it is finalized, a worker (an "engine" in the skill's briefs) checks the draft. `DIR` is the run directory.

*The request.* The SELECT BRIEF has the judge write one verify query and only one, `DIR/r3_verify.md`. It holds the whole current draft, copied from `DIR/proof.md` with `cat` in the shell and not retyped.

*What the checker is asked.* The check goes step by step. Each inequality, interchange, cited result and "it follows that" is tested for whether it actually follows as written. The report lists every error or gap in order of severity and says explicitly whether the main claim is proved.

*When the checker is cut off.* A finished report is `DIR/r3_verify.answer.md`. An engine stopped part-way leaves `DIR/r3_verify.partial.md`, its unfinished notes. The FINALIZE BRIEF says the gaps listed in such a report are still worth checking, while its missing final verdict tells nothing either way. The same caution covers any `.partial.md` file: it is unverified, so a proof inside one is a lead to check and not a result.

*What the judge does with it.* After saving the incoming draft as `DIR/judge/finalize_previous_proof.md`, the judge builds the final proof.md from the best of the last wave's full proof attempts, the commit results in `DIR/r3_q*.answer.md`. It falls back to the draft when none improved on it or no results exist. It repairs whatever it can of the gaps the verify query found, using the material it has, and runs python3 on every concrete computational claim it relies on.